A newspaper's platform developer is bringing up a second machine for the link between Claude and the article archive. He has started drafting a plan to generate a fresh TLS certificate on that machine, and he wonders which of the two machines counts as the primary one.

For an MCP tunnel in Claude Enterprise running on several Docker Compose hosts, the roles are fixed by order. The "first host" is the one that was set up first. It ran the setup component, unless the organization uses its own server certificate. Any host that joins later is an added host.

An added host uses the first host's server certificate and certificate authority (CA). The developer can drop his plan to generate something new. He copies `data/tls.crt` and `data/tls.key` from the first host to the added one, and he doesn't run setup there.